**Q: I just flashed the claude-desktop-buddy firmware and my little guy has his eyes closed and is breathing slowly. I assume that means he's connected to Claude and has nothing to do?**

No, that animation means the device is not connected. In Anthropic's claude-desktop-buddy firmware, closed eyes and slow breathing belong to the `sleep` state, which is triggered when the bridge is not connected. The bridge is the Bluetooth Low Energy (BLE) link between the desk pet and the Claude desktop app. A connected pet with nothing urgent going on is in a different state, `idle`, where it blinks and looks around. To connect, enable developer mode in the app, open **Developer → Open Hardware Buddy…**, click **Connect**, and pick your device from the list.